Claim an item, run it, and repeat: a Python webhook handler for self-hosted Claude Managed Agents workers (beta) works through its environment's queue with one asynchronous loop. Both halves of the loop take the environment ID and environment key, and `/workspace` must exist and be writable beforehand. Running an item falls to `handle_item()`. Claiming falls to `client.beta.environments.work.poller()`, set up with `block_ms=None`, `reclaim_older_than_ms=2000`, `drain=True`, and `auto_stop=False`.

```python
async def run_queued_work() -> None:
    async for work in client.beta.environments.work.poller(
        environment_id=environment_id,
        environment_key=environment_key,
        block_ms=None,
        reclaim_older_than_ms=2000,
        drain=True,
        auto_stop=False,
    ):
        await client.beta.environments.work.worker(workdir="/workspace").handle_item(
            work_id=work.id,
            environment_id=environment_id,
            session_id=work.data.id,
            environment_key=environment_key,
            work_secret=work.secret,
        )
```